Diego administers his company's AWS account and has an access key, a secret key and a session token in his shell. A teammate asks him to check a session's mounted files, and he is unsure how to authenticate with those credentials from curl.

On Claude Platform on AWS, the curl example for List Session Resources (a beta Managed Agents endpoint) signs the request with AWS SigV4, AWS's request-signing scheme. Three pieces are involved. The `--aws-sigv4` option takes `aws:amz:`, the region and `aws-external-anthropic`. The `--user` option carries the key ID and secret joined by a colon. The session token travels in the `x-amz-security-token` header.

```bash
curl https://aws-external-anthropic.$AWS_REGION.api.aws/v1/sessions/$SESSION_ID/resources \
    -H 'anthropic-version: 2026-10-21' \
    -H 'anthropic-beta: managed-agents-2026-04-01' \
    --aws-sigv4 "aws:amz:$AWS_REGION:aws-external-anthropic" \
    --user "$AWS_ACCESS_KEY_ID:$AWS_SECRET_ACCESS_KEY" \
    -H "x-amz-security-token: $AWS_SESSION_TOKEN" \
    -H "anthropic-workspace-id: $ANTHROPIC_AWS_WORKSPACE_ID"
```

No bearer token appears in this version of the call.